When a Claude API reply ends because it used up the token limit set on the request, the response carries `stop_reason: "max_tokens"`; increasing `max_tokens` or switching to streaming addresses it. A reply that Claude brought to its own natural close is marked `"end_turn"` instead. If a custom stop sequence was what halted the output, the same field reads `"stop_sequence"`.